**Q: I'm building a support bot on the Claude Agent SDK. Is there a way to keep the agent running so I can keep talking to it, instead of firing one prompt and getting one answer?**

Yes, the feature you want is called streaming input. It holds an Agent SDK session open, and your application can send that session more than one message while it runs. Your bot passes along each new message from the user as the conversation goes on.

Streaming input brings two other abilities that a support bot is likely to use. A message can carry images, so a user could send a screenshot along with a question. Your application can also stop a response partway through and redirect Claude, which helps when the user realizes mid-answer that they asked for the wrong thing.